`/ultrareview` is a Claude Code command, added in version 2.1.111, that runs a comprehensive code review in the cloud using parallel multi-agent analysis and critique. Invoked with no arguments, it reviews the current branch. Given a pull request number, it fetches and reviews that specific GitHub PR.

```
/ultrareview
/ultrareview <PR#>
```